`{"type": "ephemeral"}` is the block-level marker for prompt caching in the Claude Messages API. It is written as the value of a `cache_control` key, and that key lives inside the content block, alongside the block's `type` and `text` keys:

```json
{
  "type": "text",
  "text": "<large shared prompt...>",
  "cache_control": {"type": "ephemeral"}
}
```

The block that should carry the marker is the last block of the stable prefix, meaning the opening part of the prompt that stays the same from one request to the next.